Launch day for a library's metadata-enrichment vendor is two weeks off, and the sign-off on its profile hasn't arrived. The project owner keeps refreshing the page and doesn't know who to ask.

The vendor uses one user profile for its whole application under Enterprise Frontier Safeguards (EFS) on Claude Platform. That path is open to it because it answers No to the question about end users and holds the key and bucket. The profile must be approved for the whole application.

Both requesting that approval and following up on it go through the vendor's Anthropic account team. A company that has no account team contacts the Anthropic sales team at https://claude.com/contact-sales. Once approval is in, and before real traffic begins, the owner sends test requests and checks that new objects appear in the bucket.